**Should I provision an S3 bucket first? We qualify for Enterprise Frontier Safeguards on Bedrock and I'm sequencing the Claude Opus 5.6 setup tasks.**

You can drop that task as far as zero data retention goes. If you're eligible for Enterprise Frontier Safeguards on Amazon Bedrock, your own use of Claude Opus 5.6 can qualify for zero data retention with no Amazon S3 bucket. The task to add is a check with AWS that zero data retention is on for your account, done before you rely on it. Where a bucket is connected already, ask AWS whether this model's data goes to it. The Cyber Verification Program is a different case with requirements of its own.